**An existing HIPAA label is not proof of the move**

Seeing a HIPAA label doesn't settle whether a Claude Enterprise organization has moved to the unified HIPAA configuration. If the organization previously used the HIPAA configuration covering chat, Claude Code (local mode), and Cowork (local mode), the label could be the older one from that setup. Reliable confirmation comes from opening Organization settings > Data and privacy and checking that it reports the unified HIPAA configuration as applied.